An engineer reading an agent's traces finds messages to an outside tool server in different places, and a few with nothing above them. He wonders whether the traces are broken.

The placement follows fixed rules for the Claude API's OpenTelemetry MCP client spans, which record messages that the API sends to an MCP server. A `tools/call` request, and any message about it such as its cancellation, sits under the `anthropic.mcp_tool_use` span for that tool use. Other messages get these parents:

| When | Parent |
| --- | --- |
| Messages API | The request's `anthropic.messages.create` span |
| Managed Agents, during a turn | `anthropic.session.turn` |
| Managed Agents, while a turn is starting | The parent of that turn's span, if it has one |
| Managed Agents, before the session's first event | `anthropic.sessions.create` |
| Managed Agents, any other time | None |

A span without a parent can therefore be normal.